Developers who want to put maps, places search, geocoding, routing or other geospatial features into an application can get guidance from a plugin in the Claude plugin marketplace on claude.com. Beyond the features themselves, that guidance covers setting up authentication, integrating the SDK and following best practices. The plugin is called Amazon Location Service, the same name as the service on which the features are built.